A frontend developer is building the chat panel for a shop's assistant. She has to draw interface components while a reply is still arriving, and she needs the full list of events her page might receive.

Two modules in the `commerce_common` package of Anthropic's anthropics/commerce-agents repository cover this, for both the shopping agent and the merchant agent.

`presentation.py` handles the components. It holds `PresentationComponent`, `PresentationExtension` and `run_presentation`, along with `enrich_partial`, which is for `ui_partial` frames.

`streaming.py` handles the events. It holds `AgentEvent`, `ToolOutcome` and `to_sse`. The list she wants is written in the module docstring of `streaming.py`, so she opens that file and reads from the top to see every event. For the partial frames in particular, she then turns to `enrich_partial` in `presentation.py`.